**Q: My MCP server is public with no login. Can it still offer webhook events?**

No. SEP-3415, the MCP Events Extension proposal created 2026-10-05, requires that `events/subscribe` and `events/unsubscribe` be called with an authenticated principal, meaning an identified caller. Servers MUST reject calls that lack an authorized principal with `Forbidden`.

The reason lies in the subscription key. Without a principal in it, a subscription would be identified only by `(delivery.url, name, arguments)`: the callback URL, the event type and its arguments. That tuple is guessable, so any caller could unsubscribe another tenant or rotate its signing secret.

An unauthenticated server can still deliver events through the other two modes: poll (`events/poll`, request/response) and push (`events/stream`, a long-lived request that delivers events as notifications).